File reads and read-only commands are the two examples used to show Claude 4 and later models what calling tools in parallel looks like. The first says "when reading 3 files, run 3 tool calls in parallel to read all 3 files into context at the same time." The second says "When running multiple read-only commands like `ls` or `list_dir`, always run all of the commands in parallel." These sentences form the middle of the stronger system prompt, the one in `<use_parallel_tool_calls>` tags.